**Member listing works on our Claude Enterprise org. Should group calls work with identical headers?**

No, group calls need one more header. In the user management beta released for Claude Enterprise (claude.ai) organizations on July 14, 2026, Admin API requests that manage groups, change group membership, or read custom roles required this:

```
anthropic-beta: ce-user-management-2026-07-13
```

Member and invite requests went without it, which is why your listing succeeds as is. For custom roles, the beta offered read access.

If your tool only reports and never changes anything, note that an Admin API key with the `read:org_audit` scope could also call every user-management `GET` endpoint. Its group and custom-role reads still fell under the beta header requirement.